**Jitter on evenly and unevenly spaced Claude Code tasks**

Jitter, the delay Claude Code adds to recurring session-scoped scheduled tasks, depends on how runs are spaced. With equal gaps, such as hourly, daily or every 10 minutes, the task is late by the same number of minutes every time, including when the session is idle. With uneven gaps, such as `:00` and `:15` each hour, the delay can differ from one run to the other. As an example, `7,37 * * * *` with a 6-minute delay fires at 13 and 43 past every hour. Picking a different minute moves the run time, but a delay is still added.